Two people can hit the same AWS or Google Cloud credential error in Claude Code and see different advice, because the hint in the middle of the message adapts to each setup. One person may be told to run `aws sso login --profile myprofile`, while another reads that credentials are managed by this environment. To work out which error you have, ignore the middle and read the first words, which never vary: `AWS credentials expired or invalid`, `AWS authentication failed`, or `Google Cloud credentials expired or invalid`.